**Q: A coworker keeps talking about "the map and the territory" when we discuss prompting Claude Code. Where does that come from, and what does it mean?**

The author of the claude.com article "A field guide to Claude Fable 5" (July 6, 2026) uses that analogy. The map is a representation of the work to be done: the prompts, skills and context you hand to Claude. The territory is where the work has to happen, meaning the codebase, the real world and its actual constraints. The author calls the difference between the two "unknowns." When Claude Fable 5 hits an unknown, the author says, it must decide using its best guess of what you want. The more work being done, the more unknowns it might run into.